Mei works on a compiler with tangled optimization passes. At the start of most Claude Code sessions she types a reminder asking Claude to think harder, and she would like deeper reasoning to be the starting point for this project.

The `effortLevel` setting does that. It sets a default effort level for any model that has no saved level of its own. Higher levels reason more deeply on complex problems, while lower ones are faster and cheaper on straightforward tasks. The key is unset by default and can go in any settings file.

```json
{
  "effortLevel": "xhigh"
}
```

Mei should put it in the project's `.claude/settings.json` or in `.claude/settings.local.json`. In the user file `~/.claude/settings.json`, Claude Code ignores the key for Opus 5.5, Sonnet 5.5, Haiku 5.5, Fable 5.2, and newer models.